Running one agent on the Messages API, the Claude Agent SDK and Managed Agents does not call for three separate definitions when the prompt, skills, tool contracts and gates are written once and shared. Claude Commerce Agents (anthropics/commerce-agents on GitHub) is built this way for both its shopping agent and its merchant agent. To demonstrate the arrangement, it ships four verticals that can be run, each presenting the two agents on top of the same libraries.